`secret_store.vault_url` (`CMA_SECRET_STORE__VAULT_URL`) applies only when a self-hosted Claude Managed Agents server sets `secret_store.type` to `azure_key_vault`, and there it is required. It holds the key vault's URL, such as `https://my-vault.vault.azure.net`. The other cloud secret managers each have a counterpart. `aws_secrets_manager` requires `secret_store.region` (`CMA_SECRET_STORE__REGION`), the AWS Region that holds the secrets. `gcp_secret_manager` requires `secret_store.project` (`CMA_SECRET_STORE__PROJECT`), the ID of the Google Cloud project that holds them.